The `usage` field on a Claude Managed Agents session object holds the same cumulative totals that the `session.usage` event reports in the events list and on the session stream. Threads have a `usage` field of their own as well, and each thread's version carries a per-thread `list_cost` and a per-thread `active_seconds`. Usage can thus be read for the session as a whole or for one thread at a time.